**`/rewind` failed with `No files were restored`. Worth retrying?**

That depends on why the Claude Code restore failed. The error text names both possibilities: `backup missing, or the file could not be updated`.

- **The backups are gone.** Running `/rewind` again fails the same way. Ask Claude to reverse its edits, or restore the files from version control.
- **Claude Code couldn't write or delete a file after you chose Restore code.** Fix whatever blocks the write, such as file permissions, and then run `/rewind` again.

Backups can go missing when the retention sweep deletes them, by default about 30 days after the session last saved one, or when Claude Code couldn't copy them into a forked session.